A retired music teacher opens her first lesson in Claude 101, the Claude Academy course about Anthropic's AI assistant Claude. A friend told her that she would be able to work with the assistant right there while studying, yet she can't do it. She is browsing without having signed in.

That is the condition she is missing. In Claude 101, learners can work with Claude directly on the lesson page, but only when they are signed in. Once she signs in, Claude is available on the page to help her work through the ideas and get more out of what she is learning. This applies from the very first lesson, so she learns about Claude by working with Claude and sees for herself what it can do.